The same March figures have three audiences at Owen's company: a controller who marks up the wording, a leadership meeting, and teammates who keep asking where spend stands during close. Claude can deliver the numbers in a form for each. A doc suits a reviewer who will read the explanation closely and edit it. Slides suit the meeting where Owen presents. A dashboard suits a team that checks the numbers through the close. He doesn't need a new request for each one. In his variance commentary message, he changes only the sentence that asks for a doc, such as "Make it a doc I can share with the controller to edit." The dashboard needs one more edit: he names the connected ledger as the source in place of the budget-vs-actuals export.